After a proxy upgrade, developers at a game studio suddenly get `403` from the Claude apps gateway. Kenji, who is on call, finds the audit reason `xff_unparseable` on the refused requests.

That reason means a trusted proxy, one listed in `listen.trusted_proxies`, sent an `X-Forwarded-For` entry that isn't an IP address. The gateway then can't know the real client, and it logs a warning once naming what to check. Kenji should find that warning first, since it won't repeat.

What happens to the request depends on the `access_control` block. Where either `allow_cidrs` or `deny_cidrs` applies to the request, the gateway refuses it with `403` and `xff_unparseable`, which is the studio's case. Where neither list applies, the gateway serves the request and treats the proxy's own address as the client IP for per-IP rate limits and audit. Kenji's fix is on the proxy, which needs to send IP addresses in that header.